**Claude Platform on AWS: how many models take effort, and do agents get a different set?**

Fifteen, and the set is identical for the Messages API and Managed Agents. Effort, which trades response thoroughness for token efficiency, is supported on Claude Fable 5.2, 5.1 and 5; Claude Opus 5.6, 5.5, 5, 4.8, 4.7, 4.6 and 4.5; Claude Sonnet 5.6, 5.5, 5 and 4.6; and Claude Haiku 5.5. No Claude Mythos model is included.

The matching lists don't mean matching configuration. Messages API requests use `output_config.effort`, while Managed Agents takes `effort` on the agent's model object or in a session's model override. With no value set, the Managed Agents default level differs from the Messages API default for some models.